**Does an accepted risk hold as long as the setting stays the same?**

*My understanding was that once we accept the risk on a failing Security posture control, it sticks until we change that setting. Am I safe to build on that?*

That assumption doesn't always hold. In the results from the Compliance API endpoint `GET /v1/compliance/organizations/{organization_id}/security_posture`, a control's `current_value` describes its present state, such as `"Off"` for Directory sync (SCIM). If Anthropic rewords a current value, an accepted risk on it is not in effect, even though you changed nothing.

This affects your counts, because the `passed` rating includes every control with an accepted risk in effect. Read each new response for the statuses `failed_check_accepted_risk` and `attested_accepted_risk` to see which accepted risks apply now.